**External ID endpoint in the Salesforce REST API**

The path `/sobjects/{type}/{extField}/{extValue}` addresses a Salesforce record by an external ID field and value. `GET` reads the record, `PATCH` upserts it (creating or updating), and `DELETE` removes it. The API reference in the `salesforce-api` skill of Anthropic's claude-tag-plugins repository describes the `PATCH` responses this way:

```
201   created
200   updated
300   external ID isn't unique; matching records returned
```

The body of a `201` or `200` response includes `"created"`. Adding `?updateOnly=true` ensures that the call never creates a record.